The AskUserQuestion tool, which asks a user questions with described options during a Claude Code slash command, has five recommended uses in the command-development skill of Anthropic's plugin-dev plugin:

1. Multiple-choice decisions that need explanations.
2. Complex options that require context to choose.
3. Multi-select scenarios, where the user chooses several items.
4. Preference gathering for configuration.
5. Interactive workflows that adapt based on answers.